**How much remaining life does my own CA need for MCP tunnel setup in Claude Enterprise to accept it?**

Enough to issue a server certificate for that certificate's full 90 days. A certificate authority that can't do so is refused with `the CA that you supply is not usable`, and the rest of the message names the unmet requirement.

The fix for this case is the procedure to replace your own CA. If the refused CA is the one in use, revoke nothing at this point: requests fail immediately on any install that still uses a revoked CA, until an Owner adds it again or you replace it. On a first install, repeat **Your own CA** in the Helm or Docker Compose certificate setup with the new CA.